**Giving a document a name readers will recognize**

Marcus builds a recipe assistant for a cooking school. It sends Claude a PDF cookbook through Google Cloud's Vertex AI and displays the sources behind each answer. He wants the source label to read like something a student would recognize, and he wonders where that label comes from.

It comes from the `title` field on the document block. With Claude's citations feature, `title` gives the document a name, and that name appears in the citations Claude returns, as `document_title`. In Python:

```python
{
    "type": "document",
    "source": {
        "type": "base64",
        "media_type": "application/pdf",
        "data": file_bytes,
    },
    "title": "Pastry Fundamentals",
    "citations": { "enabled": True }
}
```

Here `file_bytes` holds the base64 PDF data. Because Marcus set `title` to "Pastry Fundamentals", that is the name carried in each citation from this cookbook, so he can show it to students unchanged.